# Troubleshooting: problems caused by your machine, not your agent code

Applies to: Anthropic's Agent SDK workshop repository (`anthropics/agent-sdk-workshop`), which uses the Python Claude Agent SDK. Each error below comes from file locations, the Python environment or the terminal.

## "memory_store.json: Permission denied"

The workshop's memory system saves this file in the same directory as the code. A clone in a read-only location cannot be written to. From the repo root, the quick fix is:

```bash
chmod -R u+w .
```

## "ANTHROPIC_API_KEY is not set"

The agent reads its key from a file named `.env` in the repo root. Work through the causes from most to least likely. First, `.env` may not exist, in which case run `cp .env.example .env` and edit the new file. Second, your edit may have gone into `.env.example`, which is just a template. Third, `.env` may have been moved elsewhere, where the agents will not find it.

## "No module named 'claude_agent_sdk'"

Either the requirements were never installed, or they sit in a Python environment other than the one executing the agent. Compare the two paths and reinstall:

```bash
which python
which pip
pip install -r requirements.txt
```

Users of pyenv, conda or a virtualenv should double-check which environment they are inside before reinstalling.

## Output full of `\033[96m`

Those sequences are ANSI color codes printed as literal text. They show up when the terminal has no ANSI color support, and also when output is piped to a file. Turn colors off with an environment variable:

```bash
NO_COLOR=1 ./workshop demo
```